Two puzzles land on Stefan's desk at a game studio. An artist stopped at a lower spending amount than the rest of her team, and a new contractor has been spending with apparently nothing to stop him.

The precedence rules for Claude Enterprise spend limits cover both cases. Individual limits always override group limits, regardless of which is higher. If the artist has a low individual limit on her account, it wins over her group's more generous one, and a higher individual limit would win in the same way.

For the contractor, no limit anywhere means no limit. When a member has no individual limit and none of their groups have a limit, their spend isn't capped. Stefan can give him an individual limit or place him in a group that has one. Above all of this, an org-wide limit remains the hard ceiling.